Fable, Mythos and Opus each contribute three IDs to the list: `claude-fable-5-2`, `claude-fable-5-1` and `claude-fable-5`; `claude-mythos-5-2`, `claude-mythos-5-1` and `claude-mythos-5`; `claude-opus-5-6`, `claude-opus-5-5` and `claude-opus-5`. Sonnet adds `claude-sonnet-5-6` and `claude-sonnet-5-5`, and Haiku adds `claude-haiku-5-5`. These twelve are the models listed as supported for having a Claude SDK retry a refused request on the next listed model, the beta feature named client-side fallback.